Before adding a new hire to the security review, the lead of a houseplant-identification app wonders whether the newcomer will see only notes written from today onward.

The claude.ai Security posture page has no such cutoff by role. A member's role does not change which comments the page displays. Someone given **Can view** or **Can manage** in a custom role's **Security posture** row sees every comment displayed to an Owner. That includes comments other members saved and any comment saved before the member got access.

It also includes what the page calls "reasons": comments on an accepted risk for an automatic control or an information-only control.

Granting either setting grants access to all of these, so the lead should read through the existing comments and reasons first. With **Can manage**, the new hire could also replace and delete comments, including other members' comments.